To list the variances that need investigating, a six-column table records each line item, its variance in dollars and in percent, the direction, a preliminary driver and an action. That flagged listing is delivered along with a formatted, comparative income statement, a summary of key metrics, and suggested follow-up questions for variances that remain unexplained. An offer to drill into any specific variance with `/flux` closes the deliverable. This is the output defined for `/financial-statements`, a skill in the finance plugin of Anthropic's anthropics/knowledge-work-plugins repository.